An insurance litigator expects a claimant's business partner to tell a story under oath that differs from what he wrote two years ago, and she wants something ready if he does. The deposition-prep skill in Anthropic's claude-for-legal litigation-legal plugin has Claude build an impeachment topic for this situation. It applies if the witness is hostile or if the witness contradicts. The material is of two kinds. The first is prior inconsistent statements, which may come from documents, prior testimony or declarations. The second is documents that contradict what counsel expects the witness to say. The skill also requires that anything quoted from the record be verbatim and citable, since an invented prior statement destroys the impeachment once the witness disavows it and the transcript offers no support.